**Before a session starts in the Zoom Video SDK for Web**

To check compatibility ahead of a session, an app calls `checkSystemRequirements()`, which returns `MediaCompatibility`, or `checkFeatureRequirements()`, which returns `SupportFeatures`. Devices come from `getDevices(skip?)`, assets load through `preloadDependentAssets(path)`, and local tracks come from `createLocalVideoTrack(id?)` and `createLocalAudioTrack(id?)`. The singleton `VideoClient` is obtained with `createClient()`, with `destroyClient()` as its counterpart, and `VERSION` is a string. All of these, per the Zoom plugin's navigation guide in anthropics/knowledge-work-plugins, are static members of the `ZoomVideo` module.

```js
const compatibility = ZoomVideo.checkSystemRequirements();
const features = ZoomVideo.checkFeatureRequirements();
const client = ZoomVideo.createClient();
```